### Compliance review cases, notices and items from PHP

Working with compliance review cases, notices and items from PHP code became possible on 2026-11-24, when the Anthropic PHP SDK added support for them. That release also covered data controls for Google Cloud projects and for user profiles, under the name Google-managed data controls. Developers who need any of these features should run anthropic-sdk-php version 1.14.0, where they first appeared, or a newer release.